**"Give it a way to check its own work" in Claude Code**

"Give it a way to check its own work" is a prompting pattern from the Claude Code prompt library. You include a request to run, test, compare, or verify in the same prompt as the task itself. With that check in hand, Claude Code iterates on the result instead of stopping after one attempt. A database example:

```text
write the migration, run it against the dev database, and confirm the schema matches
```

Here the task is the migration, and the check is running it and confirming the schema.